**Resizing guidance for text-bearing images in Claude vision**

Resizing guidance for Claude vision warns that an overly large image might be scaled down before processing, on Claude Haiku 4.5 as on other Claude models, and that its text may become harder to read as a result. Pre-resizing, cropping, or combining the two are the options to consider. Any text that matters should be legible and not too small. Cropping has a limit, though: key visual context should not be removed merely to enlarge the lettering.